Metadata probing, in the Model Context Protocol (MCP), means that a client requests `/.well-known/oauth-protected-resource` to find a server's OAuth 2.0 protected resource metadata when the WWW-Authenticate header does not supply a location. SEP-985, created 2025-07-16, stated that clients which already support this probing benefit from improved interoperability under its change. The proposal is a Final historical record, and the current MCP specification holds the authoritative requirements.